**Q: My Zoom Video SDK app on Linux is pretty minimal. The SDK only needs Qt5 Core and Gui, correct?**

That list is three libraries short. The Qt5 dependencies guide in the partner-built Zoom plugin (Anthropic's knowledge-work-plugins repository) lists five required Qt5 libraries for the Zoom Video SDK on Linux:

- libQt5Core.so.5
- libQt5Gui.so.5
- libQt5Network.so.5
- libQt5Qml.so.5
- libQt5Quick.so.5

The guide's CMake configuration links the matching five names, `Qt5Core Qt5Gui Qt5Network Qt5Qml Qt5Quick`, alongside `videosdk`. These should be the Qt5 libraries bundled with the SDK, copied from `samples/qt_libs/Qt/lib/` into `lib/zoom_video_sdk/`, because the guide warns against installing system Qt5.